**First day debugging federated auth for the Claude API. Do I read the error body or open the Console?**

Let the HTTP status decide. In Workload Identity Federation (WIF), your workload trades an identity provider's JWT for an Anthropic token at `POST /v1/oauth/token`, and the two failure statuses put their explanations in different places. With `400 invalid_request_error`, read the body: the response message names the problem. With `401 authentication_error`, the body holds only the fixed text `Authentication failed`, so open the authentication history in the Claude Console at `https://platform.claude.com/keys/workload-identity?tab=history`. The deny reason is recorded on the entry for that attempt.